Working from memory, the developer of a knitting-pattern converter typed out the part of an AWS policy that lets Anthropic encrypt and decrypt with her key. Her version has a principal, two actions and a resource, and it looks finished.

One piece is missing. For customer-managed encryption keys (CMEK) with AWS KMS, the encryption statement of the key policy includes a condition on the Anthropic organization ID:

```json
{
  "Sid": "AllowAnthropicCMEKCrypto",
  "Effect": "Allow",
  "Principal": {
    "AWS": "arn:aws:iam::915198916910:role/anthropic-cmek-client-us"
  },
  "Action": ["kms:Encrypt", "kms:Decrypt"],
  "Resource": "*",
  "Condition": {
    "StringEquals": {
      "kms:EncryptionContext:anthropic:org_uuid": ["<ORGANIZATION_UUID>"]
    }
  }
}
```

She replaces `<ORGANIZATION_UUID>` with her organization's UUID, leaving off the `org_` prefix. Without the `kms:EncryptionContext:anthropic:org_uuid` condition, verification of the key in Claude fails. This is one of three statements; the full policy also has `AccountRootAdmin` and `AllowAnthropicCMEKDescribe`.